A menu-translation startup isolates each restaurant chain in a dedicated Claude Platform workspace. One chain has ended its contract, and the attempt to remove its customer record comes back with a `400`.

The record is a user profile (the `uprof_` entry for an end customer), and it is attached to a workspace. The API refuses `DELETE /v1/user_profiles/{id}` until every workspace with that profile attached has been archived. Archiving can be done through the Admin API, which requires admin access, or in the Claude Console.

Archiving has lasting effects that the startup should weigh first:

- It can't be undone.
- All requests through that workspace stop.
- The workspace's files and batch results can no longer be reached.

The team saves any translated menus it still needs, deletes whatever has to be erased, archives each attached workspace, and then sends the delete.